**Q: I do our marketing, our hiring and our board prep, because there's nobody else. What in the Claude for Nonprofits plugin helps with any of that?**

The plugin's "Extend your team" skills cover all three areas. For marketing, Claude can plan a campaign sized to your team's bandwidth, learn to draft in your organization's voice, and give content a second read before it goes out. For hiring and people, it builds a job post with an interview guide and scoring rubric, plans a new hire's first 90 days, and answers staff questions from your own handbook. For board and leadership, it shows which skills your board lacks, drafts outreach to candidates you have in mind, prepares an orientation packet for new members, and plans the deck for your next meeting.